`thread_fingerprint_mismatch` is a 400 error code of message threads, the beta feature (header `message-threads-2026-08-12`) that lets the Messages API hold a Claude conversation between requests. On the Claude API, one trigger involves the server-side `fallbacks` field. A thread created with `fallbacks` needs the field on every continue request, and a thread created without it must never gain it. Adding it or dropping it midway returns this error. Changing the value of `fallbacks` from one request to the next is allowed.